A smart-home app makes Claude Fable 5 pick one of its device tools on every voice command by sending `tool_choice` as `{type: "any"}`. After a trial switch to `claude-fable-5-2`, those requests all fail.

Forced tool choice, meaning `{type: "any"}` or `{type: "tool", ...}`, returns a 400 error on Claude Fable 5.2. The same holds when moving from Claude Mythos 5 to Claude Mythos 5.2. Replace it with `{type: "auto"}`, write an explicit instruction that names the tool, and set `strict: true` on the tools so that calls match their schemas. Where a tool was forced only to get schema-valid JSON, use JSON outputs instead. One exception applies: in an organization with customer-managed encryption keys, neither strict tool use nor JSON outputs is available for Claude Fable 5.2, so the app validates tool input itself.